**Finding out what a waiting MCP task needs**

A client that wants to know what information a background task is waiting for makes two calls in the persistent (Tasks) workflow described by SEP-2322, the Model Context Protocol proposal on Multi Round-Trip Requests created on 2026-02-03. The first call reveals only that the task has the status `input_required`. The second returns the actual requests in an `inputRequests` field. The status comes from `tasks/get`, and the requests come from `tasks/result`. Revisions to MCP after the proposal was finalized are not reflected in it.